**Branching a script on the key check**

A Python script that adds a customer-managed encryption key (CMEK) to Claude Platform needs to know whether the key passed its check, and if it didn't, why. The Admin API answers both questions in the validation response. A passing key yields `{ "type": "external_key_validation", "status": "success", "error": null }`, while a failing one yields `failure` along with an explanation. The script reads the verdict from `validation.status` and the explanation from `validation.error`.

```python
validation = client.organization.external_keys.validate("ekey_<id>")

if validation.status == "failure":
    print(validation.error)
```